**New here. What do I have to set up before Claude Cowork can build a deck from my company's tools?**

There are three requirements for the board-deck workflow that Claude Academy describes:

- You need Claude Desktop, with access granted to your local files.
- At least one source has to be connected: Slack, Google Drive or email.
- Claude in Chrome is needed if your prompt asks for checks against live dashboards, as the example prompt does with Looker and Delighted.

You don't have to connect all three of Slack, Drive and email, since one meets the minimum. The previous quarter's board deck is optional context. Including it helps with continuity and with comparing one quarter to the next.